**Timeline: how the International Rescue Committee's Burkina Faso dashboard pilot unfolded**

This sequence comes from Anthropic's interview with Kristy Crabtree, global lead of technology for programs at the International Rescue Committee (IRC), about a pilot that uses Claude.

**Standing arrangement.** Technical units at IRC headquarters drive the organization's global practice areas, among them malnutrition, immunization, contraception and infectious disease control. Crabtree's Technology for Programs team works with the global practice leads on priority projects where technology can help drive, deliver, measure or scale a program.

**A regional need emerges.** A higher-level need arose around visualizing IRC data across sub-Saharan Africa.

**Countries are invited.** The IRC reached out to six countries. Of Burkina Faso, Crabtree said, "They were actually the ones that raised their hands first."

**The test is framed.** The aim was a custom visualization template that could be applied and modified at facility level by a measurement specialist, someone without coding or engineering experience.

**The template takes shape.** Burkina Faso staff supplied indicators they commonly track. Crabtree and the Regional Measurement Advisor made the template with Claude, and it became an HTML dashboard.

**The teams take over.** Crabtree said tech projects of this kind normally require a lot more coaching. Here the teams ran with the template because it was easy to use, telling her things like: "I want to change this, and I actually just did it myself."

**New measures appear.** The teams began tracking things such as targets versus actuals and associated grants. Crabtree said they came up with better ideas because they are health professionals working with measurement professionals.